A PHP application that holds an AWS access key, secret key and session token can use them to reach Claude on Amazon Bedrock's `bedrock-runtime` endpoint. The Anthropic PHP SDK accepts all three, plus a region, through `Bedrock\Client::withCredentials` in the `Anthropic\Bedrock` namespace. Reply text comes from `$message->content[0]->text`.

```php
<?php

use Anthropic\Bedrock;

$client = Bedrock\Client::withCredentials(
    accessKeyId: getenv('AWS_ACCESS_KEY_ID'),
    secretAccessKey: getenv('AWS_SECRET_ACCESS_KEY'),
    region: 'us-west-2',
    securityToken: getenv('AWS_SESSION_TOKEN'),
);

$message = $client->messages->create(
    maxTokens: 256,
    messages: [['role' => 'user', 'content' => 'Name three PHP frameworks.']],
    model: 'global.anthropic.claude-opus-4-6-v1',
);
echo $message->content[0]->text;
```

Because Claude Opus 4.6 on Bedrock doesn't support API version `2026-10-21`, use an SDK release that predates that default.